**Q: Since Files API types are in `Anthropic.Models.Files`, I typed `using Anthropic.Models.Batches;` for batch work in C#. Wrong guess?**

Yes, the pattern doesn't carry over. The Anthropic C# SDK nests its Batch API types under the messages namespace, so the directive has one more segment:

```csharp
using Anthropic.Models.Messages.Batches;
```

The two namespaces sit at different depths: Files API types are in `Anthropic.Models.Files`, and Batch API types are in `Anthropic.Models.Messages.Batches`. The batch namespace needs its own `using` line even when the file already imports `Anthropic.Models.Messages`, which holds the non-beta request and response types such as `MessageCreateParams` and `TextBlock`.